A `select:cancel` binding meant to cancel Claude's questions with one press in Claude Code's vim mode should use a key pressed with Ctrl or Alt. A bare letter or digit goes to the `Other` row as text and never reaches your bindings. This example in `~/.claude/keybindings.json` uses Ctrl+Q:

```json
{
  "bindings": [
    {
      "context": "Select",
      "bindings": {
        "ctrl+q": "select:cancel"
      }
    }
  ]
}
```

It works for questions where you select one option. In screen reader mode or multi-select questions, cancel with Escape.